**Q: Are the below / at / above tiers from `k12-lesson-differentiation` basically fixed reading groups for the term?**

They are not. Rule R5 of the ELA reference in Anthropic's `k12-lesson-differentiation` skill requires flexible-grouping language in the teacher plan, and it rules out "static reading-level tracks."

Flexible grouping here has two conditions. Tier assignments are tied to evidence from the lesson at hand, which the rule stresses as "THIS lesson's evidence." The plan must also say explicitly that assignments can be revised based on the results of the formative check, the concrete mid-lesson or end-of-lesson prompt that gauges readiness. A student placed in the below-level tier can therefore be reassigned when those results support it.